**When is it OK to give an MCP resource an https:// URI?**

Use `https://` when the resource lives on the web and the client can get it there without your help. Under the Model Context Protocol (MCP) specification version 2026-07-28, this scheme represents a resource available on the web, and servers SHOULD reserve it for cases where the client is able to fetch and load the content directly on its own.

The test is simple: does the client need to go through your MCP server, for example with a `resources/read` request, to obtain the contents? If it does not, `https://` is appropriate. If it does, the specification recommends another scheme or a custom one.